The `resources` argument of `client.beta.sessions.create` in the Python SDK mounts a GitHub repository when one of its entries has the type `"github_repository"`. Claude Managed Agents clones that repository into the session container before the agent begins execution. The fields `type`, `url` and `authorization_token` (a GitHub Personal Access Token with repository access) are required. The optional `checkout` selects a branch or commit and defaults to the repository's default branch.

```python
import os

session = client.beta.sessions.create(
    agent=agent.id,
    environment_id=env_id,
    resources=[{
        "type": "github_repository",
        "url": "https://github.com/owner/repo",
        "authorization_token": os.environ["GITHUB_TOKEN"],
        "checkout": {"type": "branch", "name": "main"},
    }],
)
```